For a music-production assistant, the developer is building a chart of why session summaries come back empty and needs categories for it.

With on-demand compaction on the Claude API (beta `compact-2026-09-04`, field `"compaction": {"type": "summarize"}`), a response that has no `compaction` block is still a 200 with empty `content`. Its `stop_reason` comes from the summarization call and supplies the categories:

- `max_tokens` means the summary was cut off.
- `model_context_window_exceeded` means there was no room for the summarization prompt.
- `end_turn` means no text was produced.
- `refusal` is another possible value.
- `tool_use` is the remaining possible value.

Grouping empty responses by these five values separates a small output allowance from a history that left no space for the prompt. Successful attempts are counted separately, because they report `stop_reason: "compaction"` and hold the signed block.